The user settings `env` block in Claude Code applies before the eligibility check for server-managed settings. It can therefore restore delivery after a shell export of a `CLAUDE_CODE_USE_*` variable or a non-default `ANTHROPIC_BASE_URL` has caused the fetch to be skipped. Set the exported variable to `""`:

```json
{
  "env": {
    "ANTHROPIC_BASE_URL": ""
  }
}
```

Removing the export from the shell works as well. Administrators who want policy enforced without depending on users to change their shells should deliver it through endpoint-managed settings instead.